Marta, a backend developer, runs the service that inspects her company's Claude prompts. After a colleague edited the settings, her gateway began rejecting the incoming calls because an expected header seemed to be missing. She wants to learn which headers are attached now.

Her service is the organization's Inference hooks endpoint, and its configuration history is in the Compliance API activity feed:

```
GET /v1/compliance/activities?activity_types[]=inference_hooks_config_updated
```

In each `inference_hooks_config_updated` activity, `extra_header_names` lists the names of the custom HTTP headers attached to every Inference hooks request after the change. A null value means that update did not change headers, so Marta looks for the latest activity with a list. The feed can confirm that a header name is present, but it cannot show what the header contains: header values are write-only and are never recorded.